**Accumulating `agent.message` previews, dreaming and MCP Tunnels in Java**

A helper that accumulates session deltas for `agent.message` previews became available to Java developers on 2026-07-16. Support for MCP (Model Context Protocol) Tunnels and for the feature called dreaming arrived on that date as well. All three were part of Anthropic Java SDK release 2.49.0.